Ninety days, or 7,776,000 seconds, is the longest expiry available for a Claude Files API file, and 3,600 seconds (1 hour) is the shortest. Any whole number of seconds in that range can be chosen at upload time and is counted from the upload. The choice cannot be revised later, and reaching the expiry does not guarantee deletion. In the Anthropic PHP SDK, version 0.43.0 or later without a beta header, the setting is `expiresInSeconds`.

```php
use Anthropic\Core\FileParam;

$temporary = $client->files->upload(
    file: FileParam::fromString($content, 'report.txt', contentType: 'text/plain'),
    expiresInSeconds: 7776000,
);
```